fakechat, the Claude Code plugin with a browser UI for testing the channel contract, provides two tools. The first, `reply`, sends a message to the browser UI. The second, `edit_message`, edits a message that was sent earlier and does so in place. Those two entries make up the whole tool table in the plugin's README.